For a role at the workspace level on Claude Platform, as opposed to the level of the whole organization, there are four names to choose from, and each one begins with the prefix `workspace_`. The prefix sets them apart from Claude Console organization roles like `admin` or `developer`. Written out in full, the choices are `workspace_admin`, `workspace_billing`, `workspace_developer` and `workspace_user`.